A security reviewer gets a small change request: let the bug-fixing agent browse the web and update tickets. The author calls it a convenience, and she has to decide how hard to look. The design rules of the Sentry autofix quickstart in anthropics/claude-quickstarts tell her to look hard. In that project the Claude Managed Agents agent has a shell whose permission policy is `always_allow`, and it reads attacker-writable text, since outsiders can write the error data it works from. Anything that could widen what the agent reaches therefore "needs the same scrutiny as handing a stranger that capability." The rules name four examples: a new `allowed_hosts` entry, an enabled web tool, `update_issue`, and `execute_sentry_tool`.